A purchasing clerk named Yuki works in a procurement system that her own company's engineers built. At quarter end she opens purchase orders one after another and copies line items into a spreadsheet by hand.

Claude in Chrome makes that system scriptable. The same is true of web apps behind a login and of anything else with a browser interface, including tools a team made for itself. The condition is that Yuki is already signed in, because Claude works in her authenticated session and can't log in for her. Once she is in, she can write a plain request such as:

"Open the procurement system, find every PO from our top ten suppliers in Q3, and pull the line items into a spreadsheet."

Claude navigates the system in Chrome, finds the orders, and gathers the line items.